**Linked**, **Unlinked** and **Not linked** are the three statuses on the Claude Console's User profiles page in the Claude Platform OAuth beta. They describe a profile's connection, the record tying a customer's Claude organization to the profile. **Linked** marks an active connection, **Unlinked** marks one that has ended, and **Not linked** marks a profile that was never linked. These statuses, along with the **Unlink** action, are visible only to members who hold the Admin role.